**After I dropped effort to `medium`, Claude Opus 4.8 fixed the function I named but didn't volunteer anything extra. Is that a bug?**

That is expected behavior. Claude Opus 4.8 respects the effort parameter, the setting that trades intelligence against token spend, strictly, and especially at the low end. At `medium` and `low`, it scopes its work to what you asked instead of going beyond the request. That restraint helps latency and cost. The tradeoff appears at the bottom of the range: a moderately complex task running at `low` effort carries some risk of under-thinking, so watch for shallow results if you step down further.